**Q: Building a model picker, and I only want to show a "run in US" toggle where it works. Which Claude model IDs support data residency?**

Data residency, which includes the `inference_geo` parameter for choosing where inference runs, lists these models as supported:

- **Fable:** `claude-fable-5-2`, `claude-fable-5-1`, `claude-fable-5`
- **Mythos:** `claude-mythos-5-2`, `claude-mythos-5-1`, `claude-mythos-5`, `claude-mythos-preview`
- **Opus:** `claude-opus-5-6`, `claude-opus-5-5`, `claude-opus-5`, `claude-opus-4-8`, `claude-opus-4-7`, `claude-opus-4-6`
- **Sonnet:** `claude-sonnet-5-6`, `claude-sonnet-5-5`, `claude-sonnet-5`, `claude-sonnet-4-6`
- **Haiku:** `claude-haiku-5-5`

That makes 18 IDs, with a single Haiku model among them. Hide the toggle for anything older than Claude 4.6, because sending `inference_geo` to those models produces a 400 error.